**The app, the agent and the sandboxed shell**

Claude Desktop on 3P makes most of its network connections from three parts. The app is the Claude Desktop window itself. The agent is the Claude Code engine that the app runs for every session in the Claude and Code tabs. The sandboxed shell is the isolated environment where the commands that the agent runs in a task, such as `curl`, `pip` and `npm`, execute. These parts do not all resolve the proxy in the same way.